**A stalled proposal and a silent author**

Lukas depends on a Model Context Protocol (MCP) proposal whose author changed jobs and has stopped answering messages. His colleague Rina dislikes where a different, active proposal is heading. Each would like to take over.

Only Lukas has grounds. Ownership of a Specification Enhancement Proposal (SEP) may pass to a new author when the original author no longer has time for it or cannot be reached. If that happens, the original author stays on as co-author if they wish.

Rina's case does not qualify, because disagreement with an author's direction is not grounds for transferring a SEP. Her route is to write a competing SEP that sets out the design she prefers.